To give an existing Claude Managed Agents agent a new system prompt from Go, for example one telling it to always write tests, supply two values together: the replacement text and the version of the agent you hold. The text is wrapped with `anthropic.String` and the version with `anthropic.Int`. Both belong in `anthropic.BetaAgentUpdateParams`, which is handed to the beta method `client.Beta.Agents.Update` along with the agent ID.

```go
params := anthropic.BetaAgentUpdateParams{
    Version: anthropic.Int(agent.Version),
    System:  anthropic.String("You are a helpful coding agent. Always write tests."),
}
updatedAgent, err := client.Beta.Agents.Update(ctx, agent.ID, params)
```